**Q: New to Claude Fable 5.1. Which knob controls speed and cost versus quality, and where should I set it?**

The knob is effort. On Claude Fable 5.1, effort is the primary control for trading intelligence against latency and cost. There are five levels: `low`, `medium`, `high`, `xhigh` and `max`, and the default is `high`. Begin at that default, then run the other four levels against your own evals, meaning test cases drawn from your real task. The comparison shows how quality, response time and cost shift for your workload. If latency or cost at `high` is more than the task warrants, testing the other effort levels is the place to start.